# How to choose whose skill and plugin uploads Claude scans

On the Claude Enterprise plan, skill and plugin security scanning checks new versions of skills and plugins for signs of misuse, such as sending files to a service nobody chose. It doesn't apply to organizations using customer-managed encryption keys (CMEK), zero data retention (ZDR), or HIPAA configurations. If your organization uses custom roles, you can decide role by role which members have their own uploads and edits scanned.

**Set the capability**

1. Go to **Organization settings > Roles** (claude.ai/admin-settings/roles).
2. Open the role you want to change.
3. Select its **Capabilities** tab.
4. Turn **Skill and plugin security scanning** on or off.

Repeat these steps for every role that should have scanning.

**Check members who hold several roles**

One role with the capability is enough. Suppose a member belongs to both an Analyst role and a Marketing role, and only Analyst has the capability turned on. The skills and plugins that member uploads or edits for themselves are scanned.

**Check members with no covered role**

When none of a member's custom roles has the capability, Claude doesn't scan what that member uploads or edits for themselves. The gap reaches past the member: if they share an unscanned skill with a teammate, it is unscanned for the teammate too. Before leaving the capability off for a role, consider who its members share skills and plugins with.

The capability concerns members' own uploads and edits. Skills and plugins added to the organization's library are scanned whoever adds them.